**Delivery options for Claude gift subscriptions**

Claude gift subscriptions, when they could still be bought, offered two ways of reaching the recipient. The first was email delivery, which sent the gift to the recipient's inbox. The second was a shareable link, which went to the purchaser to pass along. Both options describe gifts bought before purchasing became unavailable; new gifts cannot be purchased at present.